**Q: OK, my tool loop finished and Claude has stopped asking for tools. Where is the actual sentence I show the user?**

It is in the last response, the one whose `stop_reason` was no longer `"tool_use"` and so ended the loop. On the Claude API, `response.content` is an array of typed blocks, so find the block whose type is `"text"` and read its `text` attribute. With the Anthropic Python SDK, put this after the `while` loop:

```python
final_text = next(block for block in response.content if block.type == "text")
print(final_text.text)
```

Note that `final_text` is the block object, and `final_text.text` is the string. For a calendar agent, that string is the natural-language reply, such as a confirmation that the standup was set up with everyone invited.